Share chats externally, the admin setting that lets members of a Claude Team or Enterprise organization invite outside people to view a chat, isn't offered to every organization. It isn't available for HIPAA-ready organizations or for organizations that use customer-managed encryption keys. The setting belongs in the Sharing section of Organization settings > Data and privacy. An admin who doesn't see it there can conclude that it isn't available for their organization.